**Default values in the returned `model` object**

The `model` object in a Claude Managed Agents create or update response can hold more than the request did. When a partial object is sent, the response fills in the omitted `model` fields with their default values. A request might contain only:

```json
{"id": "claude-opus-5-6", "effort": "high"}
```

One exception applies to updates: if the model `id` is unchanged and `effort` is omitted, the stored effort level is left alone, whereas changing the `id` resets an omitted `effort` to the new model's default.